Spelling, case and punctuation are all things to verify while writing a Claude skill. A folder not named in kebab-case (the style of `skill-name-in-kebab-case`) fails the check, as does any filename other than exactly SKILL.md. Frontmatter missing its --- delimiters fails too, along with a name field containing spaces or capitals, a description that omits either WHAT the skill does or WHEN to use it, and XML tags (< >) in any location. Anthropic lists these requirements in the development stage of the quick checklist in its Complete Guide to Building Skills for Claude.